The Pro plan does not include monthly API credits for the Claude Platform. These credits, which are used to build Claude into apps and agents with the Claude API, are offered only on Max, Ultra, and Team plans, including discounted Team plans. A Pro subscriber can't claim them, and Free and Enterprise plans aren't eligible either.